Someone who keeps recruiting data in Gem and wants to reach it from Claude can find a plugin for that purpose in the Claude marketplace on claude.com. Three uses are named for it: accessing the data, analyzing it and managing it, all within Claude. The plugin is listed under the name Gem, and it works by connecting Gem with Claude.